Writing a custom Kubernetes Job to refresh a certificate seemed necessary to a developer at a comic book distributor, whose cluster links Claude to the stock system. The cluster already has what she needs.

The Helm install of a Claude Enterprise MCP tunnel includes a CronJob named `mcp-tunnel-cert-renew`. When the setup component issued the server certificate, she renews it by creating a Job from that CronJob, waiting for it, reading its log and deleting it:

```bash
kubectl -n mcp-tunnel create job renew-now --from=cronjob/mcp-tunnel-cert-renew
kubectl -n mcp-tunnel wait --for=condition=complete job/renew-now --timeout=120s
kubectl -n mcp-tunnel logs job/renew-now
kubectl -n mcp-tunnel delete job renew-now
```

If the last setup run failed, she runs setup again first. An install under another name uses it in place of `mcp-tunnel`, a certificate that you issue is renewed by you, and a research preview tunnel needs release 3.0.0 or later.